**What `next_user_message` matches**

The value `"next_user_message"` in `clear_at` tells the Claude API to clear a turn-scoped system message when the next user message arrives (beta `mid-conversation-system-clear-at-2026-08-21`). That message does not have to contain text typed by a person. A user message holding only `tool_result` blocks counts, so a reminder is cleared by the next round of tool output.

```text
user       tool_result
system     clear_at: "next_user_message"
assistant  tool_use
user       tool_result only   <- clears the system message
```